**I'm new to following enterprise AI stories. Why did Quantium's CEO put AI into every job instead of running it as a special project?**

Adam Driussi, Co-founder and CEO of Quantium, explained the reasoning in Anthropic's case study on the company's use of Claude. He said the data analytics and AI consultancy had used AI to extract real value from data for over two decades. When generative AI emerged, Quantium recognized that it would completely reshape how businesses operate and make decisions, and for that reason it embedded AI into every role. Driussi summed up the approach this way: "It's not a separate initiative; it's how we work." He added that this hands-on experience lets Quantium share practical insights with clients.